Bid season at a construction-estimating startup means drafting very long specification documents, many at a time, with no one waiting on screen. The Java developer has bulk submission working through `client.messages().batches()` and wonders where an experimental capability gets plugged in.

The Message Batches API processes Messages API requests asynchronously at 50% of standard prices, and the Claude Java SDK gives it a second entry point. Any batch that needs a beta feature goes through `client.beta().messages().batches()`. One such beta is `output-300k-2026-03-24`, which raises the `max_tokens` cap on response length to 300,000. It works only on supported models, not on Claude Opus 5.6 or Claude Sonnet 5.6.

```java
BetaMessageBatch batch = client.beta().messages().batches().create(BatchCreateParams.builder()
    .addBeta("output-300k-2026-03-24")
    .addRequest(specRequest)
    .build());
```

`BatchCreateParams` here comes from `com.anthropic.models.beta.messages.batches`, and `specRequest` is a `BatchCreateParams.Request` that names a supported model.